**If I want the most accurate possible reading of engineering schematics from Claude Fable 5.1, what architecture should I aim for?**

Aim for an agent with a container. The full vision benefit from Claude Fable 5.1 comes from three things together:

- The model runs as an agent instead of answering in one shot.
- It has access to a container where the raw images or videos are stored.
- That container has basic image-processing libraries, such as PIL and OpenCV.

With those in place, the model can analyze a schematic, crop into a dense area, and visually verify its reading, which is how it does its best work on complex visual inputs. A standalone cropping tool is the lighter fallback when a container is too much overhead. It helps, but the container setup is what delivers the full benefit.